A retailer that needs Claude to write descriptions for a whole product catalog overnight has no user waiting on each reply. Work of that kind can run at half of standard prices if the Messages API requests are submitted together and processed asynchronously. The Claude API feature that offers the 50% rate is the Message Batches API, and batches are sent to it with `POST /v1/messages/batches`.